**Connecting Claude Code to Vertex AI from the login screen**

Four setup steps gained interactive guidance for Claude Code users on Google's cloud in version 2.1.98: authenticating with GCP, configuring the project and region, verifying the credentials, and pinning the model. To be walked through them, a user chooses "3rd-party platform" on the Claude Code login screen. The feature covering these steps is the interactive Google Vertex AI setup wizard.